Anthropic's smallest Claude model has a specific place in cost optimization: high-volume work whose outputs can be checked. Long agentic loops are not its territory. The measurement behind this placement used knowledge questions, where the smallest model's cost per question was a fraction of that of the model one tier below Claude Fable 5.1 and its accuracy was markedly lower. As with any candidate, its value should be priced in cost per completed task on the application's own traffic.